The request body that reaches the Claude API matters for Anthropic's text watermark, the mark on text from supported Claude models, and it can differ from what a developer typed. A framework or client library might insert `temperature`, `top_p`, or `top_k` by itself. On Claude Opus 4.6, Claude Sonnet 4.6, Claude Opus 4.5, Claude Sonnet 4.5, Claude Haiku 4.5, and Claude Opus 3 (model access on request), a non-default value for any of them means the output might not be watermarked, so an application that needs the watermark inspects the body actually sent.